**Q: Release status, platforms and data retention for multiagent orchestration in Claude Managed Agents, in one answer please.**

Status: it is a beta feature, and the beta header is `managed-agents-2026-04-01`.

Platforms: it is in beta on the Claude API, Claude Platform on AWS, Claude Models on Google Cloud (Anthropic managed) and Amazon Bedrock. On Bedrock, the agent's `multiagent` block takes only the `coordinator` type; the `multiagent_20261001` type and advisor models are not available.

Retention: the feature is not eligible for Zero Data Retention (ZDR), with one exception, which is self-hosted Managed Agents under Legacy ZDR. Sessions are stateful resources, and their transcripts persist until you delete them.